`programs.cyber.tiers` is a map in a Claude API user profile that lists the Cyber Verification Program's tiers by key: `a` is Specialized Access, `b` is Red Team Access and `c` is Defense Access. No tier implies another, so code should read the exact tier it needs. Anthropic may add tiers, and an unrecognized key should be ignored. The map is `{}` on responses that do not report tiers, such as the list of user profiles. Under `user-profiles-2026-09-04` and earlier beta headers, `programs` is absent.